Both the DRAFT BRIEF and the REFINE BRIEF of the `siege` skill, part of the math-proof plugin for Claude Code, tell the judge sub-agent to be honest about what has not been proved. The draft brief governs the first writing of `proof.md` after the rounds, and the refine brief governs later rewrites of it. Each carries the same principle: "a clearly-marked gap is worth more than a papered-over one."